**One slide in my deck is too wordy. Can Claude fix just that one without redoing everything?**

Yes. In Claude for PowerPoint, the Claude add-in for PowerPoint, select the slide and tell Claude what should change, for example "Simplify the text on this slide." Claude makes the edit while preserving the formatting and the surrounding context, and the deck isn't regenerated.

The same approach handles additions, such as "Add a chart showing the quarterly trend." An edit can also reach across several slides: "Restructure the storyline across slides 4 to 7" reworks the narrative over that range.